**Two Claude Code messages caused by forced-login settings**

`This machine's managed settings require a first-party login` is the message Claude Code shows developers when managed settings pair an LLM gateway credential with a forced-login key such as `forceLoginOrgUUID` or `forceLoginMethod`. A different message, `Administrator policy requires a Cloud gateway sign-in`, appears in its place when the file sets `forceLoginMethod` to `"gateway"` or sets `forceLoginGatewayUrl`. Either message points to a key that shouldn't be in managed settings alongside a gateway credential.